**Q: Can I change which version `sonnet` or `opus` points to in Claude Code?**

Yes. Those short names are model aliases, and four environment variables control what they resolve to:

- `ANTHROPIC_DEFAULT_SONNET_MODEL` for `sonnet`
- `ANTHROPIC_DEFAULT_OPUS_MODEL` for `opus`
- `ANTHROPIC_DEFAULT_HAIKU_MODEL` for `haiku`
- `ANTHROPIC_DEFAULT_FABLE_MODEL` for `fable`

You can set them in the `env` block of your settings. This one makes the `sonnet` alias resolve to Sonnet 5:

```json
{
  "env": {
    "ANTHROPIC_DEFAULT_SONNET_MODEL": "claude-sonnet-5"
  }
}
```

The variables reach beyond the aliases themselves. They also control which version the account-type default uses, meaning the default model that Claude Code assigns for a given type of account.